**Q: We plan to look at the data partway through the trial. What basics does the FDA protocol template in Anthropic's clinical-trial-protocol skill want documented about that?**

A: Mid-trial looks belong in Section 9.4.6, Planned Interim Analyses, of the template in the anthropics/healthcare repository. Describe the types of statistical interim analyses and halting guidelines (if any) that you propose, including their timing. Identify who performs the statistical analysis and who reviews it. Discuss whether those people are unblinded and how the blinding will be preserved. Section 9.4.6 is filled in when applicable, and a trial to which it does not apply notes it as not-applicable.